**New to this. Where did the Claude Science desktop app actually save my chats and files? Is there a cloud copy that syncs?**

They're in a local folder on the computer that runs the Claude Science desktop app, and Anthropic doesn't host or sync that folder. It holds your conversation history, project files and artifacts, saved memory, most settings, and stored credentials. That is separate from what the app sends Anthropic: each request to Claude carries the conversation so far, and Anthropic keeps those requests as model-call logs. The standalone app has closed (access ended December 16, 2026, or January 8, 2027 for Enterprise). Saved work isn't deleted but doesn't move automatically, so add it to Claude at claude.ai/move-claude-science.